**Q: Say a claims document lands in DXC's Assure platform. What does Claude do with it, and is underwriting handled differently?**

The document goes to the document intelligence layer of Assure, DXC Technology's orchestration platform for insurance. According to Anthropic's case study, Claude classifies the document's type in under a second. It then extracts the details that matter, namely the policy, the party, the amount and the date, and flags what a human needs to do. Underwriting uses the same layer. There it reads the submission, structures the risk, and frames it for the underwriter on an exception basis.